Writing release notes for a recruiting-screen agent, a product manager wants to announce that Claude now wraps up long candidate searches neatly as its token allowance runs low. She asks engineering whether the feature is stable on any cloud. The feature is task budgets, and it is in beta everywhere it is offered: the Claude API, Claude Platform on AWS, Claude Models on Google Cloud and Microsoft Foundry. None of these platforms has a non-beta version. It also works only on select models, and the list differs by platform, so the team confirms that its model appears for its platform. Their agent uses Claude Opus 5, which every platform lists. Requests go through the Messages API with `output_config.task_budget` and the beta header `task-budgets-2026-03-13`, and the budget guides Claude without being enforced.